An infrastructure job at an online retailer runs hourly and re-sends the version that the merchandising plugin should be on. The developer sees successful responses, unchanged fields and no recorded events, and suspects that the job does nothing.

The Claude Enterprise Plugins API treats this case specially. When a plugin is already pinned (held on one version) and no version is waiting, sending the already-served version as `served_version_id` to `POST /v1/organizations/plugins/{plugin_id}` changes no field and records no event. It also skips checking the version's content scan, so success says nothing about the scan result.

One effect remains, and no field shows it: the request still sets the pin through the API. Afterward, saves in claude.ai do not change the served version until someone chooses a version in claude.ai or a publish into the plugin goes through.